**Staying in control when a formula gets repaired**

0, 1 or a custom value: those were the three options presented for fixing a #REF! error in an HR headcount model shown on Claude Academy. The person working on the model first got an explanation of why the error occurred, then picked the fix. This is how Claude for Excel, the spreadsheet sidebar offered on any paid plan, approaches formula errors, leaving the decision about what changes in the workbook with the user.